A backend engineer at a logistics firm has to design a database table for logging the desktop actions a model requests, and he wonders whether each kind of action needs its own columns. In the Claude Messages API, the tool-use blocks of the computer toolset share one shape, so most columns can be common. `ComputerScreenshotToolUseBlock` and `ComputerScrollToolUseBlock`, for example, both carry these six fields:

- `type`: always `"tool_use"`
- `id`: a string matching `^[a-zA-Z0-9_-]+$`
- `caller`: a `ToolUseCaller`
- `input`: an object specific to the action
- `name`: the action, such as `"screenshot"` or `"scroll"`
- `toolset_name`: always `"computer"`

Only the `input` object changes in structure from action to action. A scroll block holds a `ComputerScrollInput`, while a screenshot block holds a `ComputerScreenshotInput`. The `id` pattern allows letters, digits, underscores and hyphens.